**"Local" as a rule for custom eval pages**

"Local" is half of the "local and inert" rule for custom pages in the `claude-api` skill's eval and hillclimb tooling. It means the page loads nothing from the network: CDN scripts, fonts and images are all excluded. Paired with a `Content-Security-Policy` meta tag that also stops embedded content from fetching anything, this has two results. The page opens straight from `file://`, and the eval data it displays stays on the machine.